**Alerting the user from a listener, with a priority**

A listener script in the email-agent demo (Anthropic's claude-agent-sdk-demos repository, TypeScript) can put a message in front of the user and mark its display priority as `"low"`, `"normal"` or `"high"`. Setting a priority is not required, and the whole options object can be dropped.

```typescript
export interface NotifyOptions {
  priority?: "low" | "normal" | "high";
}
```

The method that takes these options is `notify(message: string, options?: NotifyOptions): Promise<void>` on the handler's `ListenerContext`, called for example as `await context.notify("Notification message", { priority: "high" });`.